**Here's my headache: I edit a file while my Claude API agent is working, and then the agent writes to it based on the version it read earlier. It writes through bash. How do I stop this?**

Move file edits into a dedicated `edit` tool and add a staleness check. A staleness check rejects a write if the file has changed since Claude last read it. In your scenario, the agent's write would be refused, because your change landed after its read.

Bash can't enforce that invariant. Your harness, the code that handles Claude's tool calls, receives each bash call as an opaque command string with the same shape for every action. A dedicated tool gives the harness an action-specific hook with typed arguments, which is the place to intercept the write and run the check. You can keep bash for the agent's broader work.